A museum is digitizing its catalog cards with a team of agents. The user tells the lead where the card files are, the lead delegates "extract the next card", and the helper has no idea which file is meant. This follows from how Claude Managed Agents (beta) multiagent sessions work. Every agent runs in a thread, a context-isolated event stream with its own conversation history. Threads share the container and its filesystem, so a helper can open what another agent wrote, but it sees none of the coordinator's conversation. Each delegated task therefore has to state its input and output file paths. Put the rule in the lead's prompt when calling `client.beta.agents.create` in Python:

```python
system="Delegate one card per task. In every task, give the input file path and the path of the JSON file to write. Write the final table to /mnt/session/outputs/."
```